Releasing a new agent version in stages requires deciding, session by session, which version runs. In Claude Managed Agents (beta), a session created from a bare agent ID string takes the latest version, which leaves no such choice. To keep some new sessions on version 1 while others use a newer version, the developer passes `agent` as an object containing `type: "agent"`, the agent's `id` and the desired `version`. The technique is called version pinning.